# How the privacy-legal Plugin Learns to Draft a Team's PIAs

A privacy impact assessment (PIA) looks different from one company to the next. The privacy-legal plugin in Anthropic's claude-for-legal GitHub repository handles that variation through its cold-start-interview skill, which gathers three kinds of input before the `/pia-generation` skill drafts anything.

The first input is what the user says. In Part 3 of the interview, the user explains what triggers a PIA at the company, whether every new feature or only certain categories. The user also says how long a good PIA is ("two pages or twenty") and who signs off, the user alone or a review committee. `/pia-generation` takes the trigger, format, depth and sign-off as the default template for every PIA it drafts.

The second input is a sample of finished work. The interview asks for one PIA the user is happy with, and it is specific about the kind: "Not a perfect one — a *representative* one." A representative PIA is meant to let Claude learn the team's structure, its tone, how deep its analysis goes and what it skips. The skill instructs Claude to extract that document's structure as a template, made up of section headings, depth of analysis and the format of risk statements. This template becomes the default output format for pia-generation.

The third input is the company's public privacy policy. Claude is told to pull out every commitment in it: data categories collected, purposes, retention, third parties and user rights. These commitments are promises that the PIA skill has to check against, because every PIA, like every data processing agreement (DPA), must be consistent with the policy.